`ProjectDeleteResponse` is the object that the Claude Compliance API returns for deleting a Claude project. Its `type` field is a constant string confirming deletion, `"claude_project_deleted"`. Its `claude_project_id` field holds the ID of the project that was deleted. A third field, `id`, is deprecated in favor of `claude_project_id` and always has the same value.

```
DELETE /v1/compliance/apps/projects/{project_id}
```